Claude Mythos Preview (`claude-mythos-preview`) handles the Messages API `thinking` field as follows. With no field, it uses adaptive thinking, in which Claude determines whether and how much to think. It accepts the type `"adaptive"`, and it accepts `"enabled"`, which is extended thinking against the token budget given in the required `budget_tokens` field. The type `"disabled"` returns a 400 error. Because the model takes both working types, `"adaptive"` is the one to send.

```json
{
  "model": "claude-mythos-preview",
  "thinking": {"type": "adaptive"}
}
```